**Which Claude models and cloud platforms let me define my own tools?**

Every Claude model supports custom tools. What changes by platform is the API through which you use them.

Both the Messages API and Managed Agents offer custom tools, for all models, on these platforms:

- Claude API
- Amazon Bedrock
- Claude Platform on AWS
- Claude Models on Google Cloud (Anthropic managed)

On three others, the Messages API is the only one listed for custom tools, again for all models:

- Amazon Bedrock (bedrock-runtime)
- Claude Models on Google Cloud (Google managed)
- Microsoft Foundry

Watch the similar names. Amazon Bedrock and Amazon Bedrock (bedrock-runtime) fall in different groups, as do the Anthropic managed and Google managed offerings on Google Cloud.